**Am I right that Claude won't write anything to my Merchkit catalog until I approve it?**

Yes, that is how Merchkit describes it. Its listing in the Claude marketplace, under the heading "Built for safe agent operation," says that every write tool previews the exact change before it applies and that "nothing is written until you confirm." The claim covers every write tool in the Merchkit plugin, not a subset of them. In practice, when you ask Claude to create or update a product or an attribute value, you see the proposed change first, and the write to your live catalog waits for your confirmation.